Message Batches API processing time on Claude Platform has a typical value and an upper bound. Most batches, which are groups of Messages API requests run asynchronously, complete within 1 hour. The maximum is 24 hours. The 1-hour figure describes the majority of batches and is not a promise for each one, so a scheduler that depends on the output should be able to wait as long as the 24-hour maximum.